The message "overage billing is not enabled for this organization" means usage credit billing is off, and "this endpoint is not supported for this organization type" means the organization lacks an Enterprise plan. Both arrive as 400 errors. The same status follows a `limit` below 1 or above 1000, over 100 `user_ids[]` values, or a malformed user ID. It also follows a `page` cursor that is invalid, comes from another API version, or no longer matches `user_ids[]`. These are the validations on `GET /v1/organizations/spend_limits/effective` in the Claude Enterprise Admin API (public beta).